**Q: My assumption is that a firm like Jane Street got AI research agents working on the first try. Is that how it went?**

No. According to Anthropic's Jane Street case study, the trading firm's developers struggled for years to build AI agents that could complete research tasks on their own across large datasets. The case study describes those early attempts as frustrating and inconsistent. It says the situation changed as models became more capable and reliable, and it points to Jane Street's adoption of Claude 3.7 Sonnet as the moment when the firm saw a step-change in how its agents handled long, multi-step tasks.